A medical writer is planning next year's workload and asks when a trial's main paper is expected, and what other outputs will follow it.

The publication timeline in Anthropic's clinical-trial-protocol skill, part of the anthropics/healthcare repository, answers in three items within Section 10.11 of the drafted protocol. The primary manuscript has a target of within 12 months of study completion. Results are also presented at scientific meetings, in either oral or poster form. Secondary manuscripts cover exploratory analyses and subgroup analyses.

For her calendar, the only dated item among the three is the primary manuscript, and its clock starts at study completion. The skill words the 12 months as a target. She would also plan for talks or posters, and for separate papers on the exploratory and subgroup work.